**Can Claude's edits still be undone after resuming a Claude Code conversation?**

Returning to an earlier Claude Code conversation does not cost you the ability to undo file changes. The snapshots of files that Claude edited stay available once the conversation is resumed. They are not part of git either, because Claude Code keeps this undo mechanism as its own thing, apart from version control. The mechanism is called checkpoints, and it applies to file changes only.